Marcus copied his editor setup from an old computer to a new one of a different kind. Now the Claude Code extension in VS Code won't start, and it shows this error:

```
Claude Code could not be started from <command>: it is the <system> build, and this computer needs the <build> build
```

The message means that the Claude Code program is the wrong platform build: it was built for `<system>`, while this computer needs `<build>`. The fix depends on one setting, `claudeCode.claudeProcessWrapper`. If Marcus set `claudeCode.claudeProcessWrapper`, he points it at a program built for `<build>`. If he never set it, he installs the VS Code extension package for `<build>` instead. In both cases he reads the real value of `<build>` from the error text on his screen.